**How to find the Slack channel behind a Claude Tag event**

Activity Feed events for Claude Tag name a Slack channel or workspace by an agent ID that starts with `cagt_`. The Claude Tag API (beta, Claude Enterprise organizations only) never returns that ID in a response, so the match to Slack has to come from the feed itself.

1. **Read the agent ID from the event.** On `ccr_agent_created`, `ccr_agent_updated`, and `ccr_agent_deleted`, it is in `agent_id`. On `ccr_agent_proxy_profile_bound` and `ccr_agent_proxy_profile_unbound`, which report a Claude Tag Bundle being attached or detached, it is in `scope_id`.
2. **Find the binding event.** Look for the `ccr_agent_slack_binding_created` event whose `agent_id` equals that value. It can be absent, because the feed might not have recorded one.
3. **Take Slack's IDs from it.** They are in `slack_team_id` and `slack_channel_id`. For a workspace, `slack_channel_id` is empty.
4. **Add the Bundle, if relevant.** Events beginning with `ccr_agent_proxy_` carry the Bundle's `id` in `profile_id`, apart from some replaced secrets.
5. **Note who acted.** When the change came through the Claude Tag API, the actor is an `api_actor` with the `apikey_` ID of your Enterprise Admin API key.

The binding event originates at setup. An API request that sets a channel up records two events, `ccr_agent_created` and `ccr_agent_slack_binding_created`. The same pair is recorded when the request returns a channel setup error, since the channel was set up before the error came back. A request of that kind can therefore be the origin of the binding event that step 2 needs.